`event.data.type` holds the type of a verified webhook event in the Python SDK, where `event` is the value returned by `client.beta.webhooks.unwrap()`. The example handler for self-hosted Claude Managed Agents workers (beta) compares it with `session.status_run_started`. Any other type gets HTTP 200 and the status "ignored", so queue processing begins only for that one event.

```python
event = client.beta.webhooks.unwrap(raw.decode(), headers=headers)
if event.data.type != "session.status_run_started":
    return {"status": "ignored"}, 200
```